Every November, an online toy shop brings on seasonal support agents. Its IT lead, Grace, wants to create their records in bulk, change their status all at once, and remove them together in January.

Zoom Contact Center has batch endpoints for this, and they use `batch_users` OAuth scopes (permission strings) rather than the single-profile `user` scopes. The Zoom plugin for Claude in Anthropic's knowledge-work-plugins repository lists them in `granular-scopes.md`:

| Operation | Scope |
|---|---|
| Batch create user profiles | `contact_center:write:batch_users:admin` |
| Batch update user status | `contact_center:write:batch_users:admin` |
| Batch update user profiles | `contact_center:update:batch_users:admin` |
| Batch delete user profiles | `contact_center:delete:batch_users:admin` |

The status row is easy to guess wrong: a batch status change takes the write scope, not the update scope. Grace needs write and delete, plus update only if she edits profiles in bulk.